While debugging a travel-planning assistant, a developer sees the lead agent hand hotel research to a helper and later receive a report, with none of the helper's searches in between. He wonders whether events are being dropped. The assistant is a multiagent session in Claude Managed Agents (beta), where a coordinator agent delegates to subagents, each in its own thread with an isolated context.

The session-level event stream is the primary thread. It shows the coordinator's trace plus a condensed view of subagent activity: thread status transitions and cross-thread messages. It does not show every subagent tool call. To see the hotel researcher in detail, he uses the per-thread endpoints. He takes the `session_thread_id` from the `session.thread_created` event, then reads history from `GET /v1/sessions/{sid}/threads/{tid}/events` or follows live activity at `GET /v1/sessions/{sid}/threads/{tid}/stream`.